# Glossary: the vocabulary of a streamed web fetch

These terms appear when a Messages API request includes Claude's web fetch tool and has streaming enabled.

**Web fetch.** The tool that retrieves the full content of a webpage or PDF. In a request that also enables web search, it is the third stage of the workflow: web search finds relevant articles, Claude chooses the most promising results, web fetch pulls in their full content, and Claude provides a detailed analysis with citations.

**`server_tool_use` block.** The record of Claude's decision to fetch. A `content_block_start` event opens it with `"content_block": {"type": "server_tool_use", "id": "srvtoolu_xyz789", "name": "web_fetch"}`. No URL is present at this point.

**`input_json_delta`.** The delta type that carries the tool's input. It arrives in a `content_block_delta` event with the same `index` as the `server_tool_use` block, for example `{"type": "input_json_delta", "partial_json": "{\"url\":\"https://example.com/article\"}"}`.

**Pause.** The gap in the stream while the content is retrieved. Fetch events and Claude's text travel in one stream, so that stream waits for the fetch.

**`web_fetch_tool_result` block.** The outcome of the fetch, delivered by a fresh `content_block_start` event once the pause ends. Claude's response continues after it.

**`tool_use_id`.** The field on the result block that repeats the `id` of its `server_tool_use` block, here `srvtoolu_xyz789`. It ties a result to its call.

**`web_fetch_result`.** The object in the result block's `content` for a successful fetch. It holds the fetched `url` and, in its own `content`, a `document`.

**`source`.** The part of the `document` that holds the data. A text page uses `{"type": "text", "media_type": "text/plain", "data": "Article content..."}`.